Pasting a URL from an API response into a browser got a wedding-venue platform's developer nowhere, and she suspects that the credential for her booking-inquiry agent is broken.

It isn't. She created a `wag` credential for workload authorization grants in Claude Managed Agents (beta, available by request), and the response's `auth` object includes an `issuer` URL:

```json
{
  "type": "wag",
  "mcp_server_url": "https://mcp.example.com/mcp",
  "aud_tenant": null,
  "scope": "tickets:read",
  "issuer": "https://identity.anthropic.com/issuers/iss_abcdefghijklmnopqrstuv"
}
```

The issuer is an identifier and doesn't open in a browser. It names her organization in every grant, the short-lived JWT that Anthropic signs for an agent. She should copy it and register it with the MCP server's authorization server. When she adds more `wag` credentials later, they will show the same value, since all of an organization's `wag` credentials share one issuer.